To give users artifacts, Design, or Slides without making them restart, an administrator needs devices on Claude Desktop 20.10192.0 or later, the version from which switching those features on applies in the open app. Switching Auto mode on or off behaves the same way from that version. A newly enabled feature is held back, however, when a different change requires a relaunch, and it arrives with that relaunch. These changes join the token limit and the banner among the Enterprise Admin Console settings for Claude Desktop 3P that need no relaunch.